**Deleting a member-owned plugin versus an organization-owned one**

A Plugins API delete (`DELETE /v1/organizations/plugins/{plugin_id}`, Claude Enterprise) cleans up different things depending on who owns the plugin. For an organization-owned plugin, the installation settings go with it. For a member-owned plugin, the shares are withdrawn and the owner loses the plugin as well. Deletion is the sole means the API offers to withhold a member-owned plugin. It requires a `manual` marketplace, still works after the member has left the organization, and is permanent.